An oncology nurse comes back from a conference with one study's registry number scribbled on her badge. She needs to know who qualifies, what the study measures and whom to call at the nearest location.

Claude's ClinicalTrials.gov connector has a tool for this, `get_trial_details`. It takes a trial's NCT identifier, the ID of a specific trial, and retrieves comprehensive protocol information. That covers the full inclusion and exclusion criteria, the study design and methodology, and the primary and secondary endpoints (outcome measures) with their measurement timeframes. It also returns all study locations with contact information, sponsor details, enrollment targets and links to published results.

After connecting ClinicalTrials.gov in Claude under Settings > Connectors, she gives Claude the NCT identifier and asks for the eligibility criteria, the endpoints and the contacts for sites near her hospital.